**I'm defining a type for Managed Agents deployments. What fields should I expect on each item from List Deployments?**

The deployment in Anthropic's example response for `GET /v1/deployments` (Claude API, Managed Agents beta) carries these fields:

- Identity: `id`, which begins with `depl_`, `type` with the value `"deployment"`, `name` and `description`.
- State: `status`, `paused_reason` and `archived_at`.
- What it runs: `agent`, an object with `id`, `type` and `version`, plus `environment_id` and `initial_events`.
- Timing and cost: `schedule` and `budget`.
- Other settings: `vault_ids`, `resources`, `metadata` and `async_tools`.
- Timestamps: `created_at` and `updated_at`.

In that example, `paused_reason` and `archived_at` are both null, so let your type allow null for them.